# Design note: sign-in prompts in multi-thread Claude Managed Agents sessions on Amazon Bedrock

**Problem.** Our agent runs child threads and calls an MCP server that may need a sign-in or consent at a link before it finishes a tool call. MCP's term for that request is an elicitation, and the Claude Managed Agents beta on Amazon Bedrock delivers it as `agent.mcp_elicitation`.

**Who creates the session.** The person must create it. The prompt is addressed to whoever signed in through an identity provider and created the session, shown as the `person_actor` in `created_by`. The agent must also name a gateway that takes the person's token. We rejected creating sessions with a `role_actor`, because on such a session the service sends no elicitation event and the tool call ends with an error result.

**What triggers the prompt.** The elicitation event itself does. `session.status_idle` is unsuitable because it requires every thread to be idle, and one busy thread would delay the prompt.

**How we track blocked threads.** Threads report four states: running, idle, terminated (no further input accepted) and rescheduled (retrying automatically after a transient error). Each status goes to the thread's own stream, and child threads' statuses are cross-posted to the primary stream, which is the one we read. A thread waiting on an elicitation emits `session.thread_status_idle` with `stop_reason.type` set to `requires_action` and the elicitation's id in `stop_reason.event_ids`.

**How long a prompt stays open.** The service sets no deadline and supplies no default answer, so the prompt stays until the person responds with `user.mcp_elicitation_response` or a `user.interrupt` reaches the thread. We withdraw it when the session is terminated or archived, since such a session accepts no events.